"Couldn't update" is a notice that can show on a home screen widget Claude made in Claude for Android (beta on the Pro, Max, and Ultra plans). Tap the notice first. If it stays, open the widget's page, which you reach by tapping the widget outside its buttons or tapping it in Artifacts. There, tap "Fix with Claude" or "Ask Claude" if either one shows.